Importing is the recovery step after a failed create with the Anthropic Terraform provider. First check whether the object exists. If it does, add an `import` block and generate the resource block, as in this workspace example:

```hcl
import {
  to = anthropic_workspace.research
  id = "wrkspc_01AbCdEf23GhIj"
}
```

```bash
terraform plan -generate-config-out=generated.tf
```

Check the result with `terraform plan`, and finish with `terraform apply`. Without the import, the next apply can create a duplicate or fail.